An operations engineer at a private equity firm has a request from the deal team: they want a finished spreadsheet file they can open later. Claude won't be running inside Excel for this job. She needs to know how the file should be produced so its cells still hold live calculations.

For a standalone .xlsx file, the 3-statement-model skill from Anthropic's anthropics/financial-services repository directs Claude to use Python with the openpyxl library and to write formula strings into cells:

```python
ws["D15"] = "=D14*(1+Assumptions!$B$5)"
```

Before the file is delivered, Claude runs `recalc.py`. That step belongs to the Python route; when Claude works inside Excel through Office JS, Excel calculates on its own.

The modeling principles themselves do not change with the environment. The skill states that they apply identically whether Claude uses Office JS or Python.